**Nextflow and Java requirements in nextflow-development**

The environment check in the `nextflow-development` skill (Bio-Research plugin, Anthropic's knowledge-work-plugins repository) expects Nextflow 23.04 or later and Java 11 or later. The skill gives a fix for each shortfall: an install command when Nextflow is missing, a self-update when its version is below 23.04, and an OpenJDK package install when Java is missing or below 11.

```bash
# Nextflow not installed
curl -s https://get.nextflow.io | bash && mv nextflow ~/bin/

# Nextflow version < 23.04
nextflow self-update

# Java not installed / < 11
sudo apt install openjdk-11-jdk
```